# Troubleshooting: Claude isn't transferring files with my connector

**Symptom:** a tool on your remote MCP server never receives an upload, or the files that it returns never reach the user. File transfers are an experimental feature for Claude connectors. These causes lie outside the tool's code.

**The connector was added by URL.** Only connectors added from the Connectors Directory get file transfers, and the connected address must be an exact match for an address on the listing. If the connector isn't linked to its listing, Claude sends it nothing and strips files from its tools' results without sending the server an error. Add the connector from the Directory.

**Customers enter their own URL.** A listing that lets each customer supply an address, for example through a **URL pattern**, gets no transfers. The listing needs one URL for all users or a fixed set under **Multiple URLs**.

**Hosts show Paused.** Anthropic's approval of your file hosts covers the server URLs that the listing had at approval time. Adding or changing a URL pauses the hosts and stops transfers. In the developer portal, click **Request a review** under **File hosts**.

**A host isn't ready.** **In review** means that no reviewer has decided. Click **Needs your reply** to respond or **Not approved** to read the reason. A newly **Approved** host needs five minutes before use.

**The organization hasn't enabled transfers.** On Team and Enterprise plans, an Owner must open **Organization settings > Connectors** and, under **File transfers**, turn on **File uploads to connectors**, **File downloads from connectors**, or both.

**The organization is excluded.** Some organizations can't use file transfers, such as those with HIPAA settings, zero data retention, customer-managed encryption keys, an IP allowlist, or a default workspace that keeps data outside the US.